**I'm signed in to Claude Code with my Claude subscription and want to send a beta header with my requests. I just add `--betas`, don't I?**

Not with that sign-in. The `--betas` flag in Claude Code is for API key users only. For someone who does authenticate with an API key, the flag names beta headers to include in API requests made with the `-p` flag:

```bash
claude -p "query" --betas context-1m-2025-08-07
```

In this example, `context-1m-2025-08-07` is the beta header value being sent. Both conditions need to hold for the flag to be the right tool: you use an API key, and you run the query with `-p`.